The saving from fallback credit (Claude Messages API beta `fallback-credit-2026-07-01`) is easiest to see with numbers. Assume 100,000 tokens of a refused conversation were cached and the fallback model charges $5 USD per million input tokens. Retrying without the token means $0.625 USD to cache that content again; retrying with it means $0.05 USD. Treat the second figure as illustrative only, because cache read pricing is not the same for every model.